Work that a user is waiting on belongs in synchronous Claude API requests, even though a 50% discount is available elsewhere. The discounted route is batch processing, and its results come back asynchronously. The 24-hour figure attached to a batch marks an expiry, with no service-level agreement behind it, so an interactive feature should not be designed around that timing.